Headcount at a podcast network fell last month, yet its learning scoreboard never dropped a name, and a producer who changed her email address still shows under the old one. The scoreboard's sync asks only for recent changes and has logged no errors.

Both symptoms match limits of the `updated_at_gte` filter on the Admin API's Claude Academy enrollments endpoint, which serves Claude Enterprise organizations without HIPAA readiness enabled. The filter lists enrollments (one member's record in one course) that changed since a given time. An enrollment leaves the list when its member leaves the organization or deletes their Claude Academy data, and a filtered query says nothing about that departure. The filter also might not return an enrollment when its member rejoins, or when an email address or a course title changes.

The scoreboard can't rely on filtered reads alone to learn of removals, returns or renames.